A food-truck ordering startup replaced its first menu agent with a rebuilt one. A Python cleanup script has to retire the original and write the exact time to a log that a Java reporting job also reads.

The archive operation in Claude Managed Agents (beta) does the retiring, and its response supplies the time:

```python
archived = client.beta.agents.archive(agent.id)

print(f"Archived at: {archived.archived_at.isoformat()}")
```

The response sets `archived_at` to the archive timestamp, so the script doesn't need its own clock. The field name depends on the SDK: Java and PHP call it `archivedAt`, while C# and Go use `ArchivedAt`.

The call is irreversible, so the script should confirm that `agent.id` belongs to the old menu agent before running it. Afterward the agent is read-only: existing sessions keep running, and new sessions cannot reference it.